Content Credentials, defined by the C2PA standard, are attached on the Claude API to supported image, video, and audio files that Claude produces in the code execution sandbox, when you download those files through the Files API. A credential is a signed manifest stored in the file's metadata. Supported formats include PNG, JPEG, GIF, WebP, TIFF, HEIC, AVIF, SVG, MP4, MOV, MP3, WAV, FLAC, and M4A. Text files, PDFs, and office documents go unsigned, since those formats aren't supported for signing.